**Deployment order with your own MCP tunnel server certificate**

The deployment sequence for a Claude Enterprise MCP tunnel that uses your own server certificate has four steps when a domain or ID is being corrected:

1. Check the certificate against the correct domain.
2. If a check fails, renew the certificate for that domain.
3. On Docker Compose, correct any added host that has a wrong value.
4. Apply the change in the cluster or on the affected hosts.

The setup component plays no part here. A research preview tunnel must be on release 3.0.0 or later to follow this sequence.